**How many pets come with claude-desktop-buddy, and will it remember the one I pick?**

The claude-desktop-buddy firmware, Anthropic's example ESP32 desk pet for the Claude desktop apps, includes eighteen ASCII pets, which are characters drawn with text. Each pet has seven animations: sleep, idle, busy, attention, celebrate, dizzy and heart.

To switch, open the menu by holding button A and choose "next pet". That option cycles through the eighteen pets with a counter. Your choice does get remembered, because the firmware persists it to NVS, the device's non-volatile storage.